Renée manages tooling for a small publisher. Stored notes for finished books pile up, and she needs to know how removing an old folder and giving a file a new name are each expressed.

The memory tool in the beta Messages API of the Claude Platform has a command for each, and both apply to files or directories. The `delete` command, `BetaMemoryTool20250818DeleteCommand`, takes a single `path`, the file or directory to delete. The `rename` command, `BetaMemoryTool20250818RenameCommand`, takes `old_path`, the current path, and `new_path`, the new path.

```json
{"command": "delete", "path": "<file or directory to delete>"}
```

```json
{"command": "rename", "old_path": "<current path>", "new_path": "<new path>"}
```

Renée's code must read different fields for each: `rename` has no `path` field and uses the `old_path` and `new_path` pair instead.